**Reading spend caps and filtering by workspace from C#**

A Console organization's usage-tier spend cap shows up as a read-only spend limit, a behavior the Anthropic C# SDK picked up on 2026-10-14 in 12.57.0. Narrowing the list of spend limits by workspace became possible on 2026-10-21, when 13.0.0 brought the `workspace_id` filter along with a scope type named `usage_tier`. Both 13.0.0 additions apply to list spend limits, an endpoint that first shipped on 2026-09-30 in 12.53.0.